**Q: I've got a transcript and no outline. Am I right that the Beehiiv plugin for Claude can turn that into a post draft?**

A: You are right. A transcript is one of five starting points that the Claude plugin marketplace lists for `draft-post`, the part of the Beehiiv plugin that writes posts. The other four are notes, an outline, a link and a topic. From any of these, it writes a new beehiiv post draft in the publication's own voice. The listing says to use `draft-post` when someone wants a new issue of their newsletter or their first post, so it serves established publications as well as people who are starting one.